A solo developer wants to find the companies, people and deals in a pile of industry newsletters. The tutorials she has found start with labeling examples to train one model that spots names and a second that classifies how those names relate. She has no labeled data.

The Claude Cookbook guide "Knowledge graph construction with Claude" replaces both models with a prompt. A single structured-output call per document, in which Claude's reply follows a schema, does the work of a trained named-entity recognition model plus a trained relation classifier. She defines the shape she wants as a Pydantic schema in Python, and that schema is the only "training" required. Each call yields typed entities and subject–predicate–object triples from arbitrary text. The guide uses the `anthropic` Python SDK with `claude-haiku-5-5` for this high-volume, schema-constrained step.